**Q: Which tasks should go into a head-to-head between two Claude models? I was planning to use average ones.**

Use the hard ones. Compare the models on the hardest tenth of your tasks, the tail of the workload, instead of on the median task. The bill is decided by the tasks that the cheaper model fails, and each such failure charges you up to three times over: the tokens of the failed attempt, then the retry, then whatever the failure costs downstream.

A comparison built from typical tasks can leave those costs out of view. Rank your tasks by difficulty, take the top tenth, and compute each model's cost per completed task on that slice.